**Q: We'd like people to see our own site for a moment before Claude asks them to approve the sign-in to our connector. Is that allowed, and what should the page contain?**

It's allowed. Claude sends `idp_hint=claude` to your MCP connector's authorization server when a person chooses to sign in with Claude. Instead of redirecting right away, respond to that request with a page that has your product's name and a single Claude button. The person sees this page before Claude's approval page, where your OAuth app's name and the details it requests are shown.

This page is optional, and it doesn't replace the Claude button that your regular login page must have. Signing in with Claude for connectors is currently in beta.